**`kubectl exec ... ping` between two sandbox pods**

This pair of commands shows whether your Kubernetes cluster blocks pings from self-hosted Claude Managed Agents sandboxes. The first lists pods with addresses, and the second pings one pod from another's `worker` container:

```bash
kubectl -n cma get pods -l anthropic.com/role=sandbox -o wide
kubectl -n cma exec <first-pod-name> -c worker -- ping -c 2 -W 2 <second-pod-address>
```

Both pods must be running, and no session may have run a command in them. If you lack two, start two sessions of an agent without tools and message each one. Pings are blocked only when the output says `100% packet loss`. Any other error proves nothing: fix it and retest.